# Requesting 16kHz mono PCM and English transcripts from Zoom RTMS

Mixed 16kHz mono L16 (PCM) audio in 20ms chunks corresponds to `content_type: 2` (RAW_AUDIO), `sample_rate: 1`, `channel: 1`, `codec: 1`, `data_opt: 1` and `send_rate: 20`. An English text transcript that stays in one language without auto-switching corresponds to `content_type: 5` (TEXT), `src_language: 9` and `enable_lid: false`. The SDK-free RTMS example in the Zoom plugin, from anthropics/knowledge-work-plugins, places these values under `audio` and `transcript` in the `media_params` object of its media WebSocket handshake, where it also sets `payload_encryption: false`.